Cost per classification can be benchmarked in relative terms when evaluating a Claude ticket classifier. The example threshold is a 50 percent reduction from the current routing method, taken on average across 100 tests. Its companion benchmark for accuracy is stated as an absolute figure: 95 percent out of 100 tests. Both numbers are illustrations of clearly established thresholds, and a team evaluates against the success criteria it has set for itself.